**Q: A default model is nice, but I want every new session to begin on it, not just some. Is there a setting for that?**

Yes. On a self-managed seat tier in Claude for government (a tier your organization creates), select **Always start with the default model**. With it selected, every new chat, task, and Code session starts on the tier's default model. By itself, the **Default model** setting applies to users who haven't picked a model or effort level in the model picker.

The option has two requirements. The tier must have a **Default model** set, and users need Claude Desktop 2.110.0 or later. Check which Claude Desktop version your users run before you rely on it.